**I run our company's Claude workspace. How much say do I have over the plugins people use, and can I roll one out to the whole team?**

If you are an Owner on a Claude Team or Enterprise plan, you have three controls. You can choose which plugins members are able to add, you can install some plugins for everyone, and you can add your organization's own plugins. A plugin is an installable package that can hold skills, MCP connectors, commands, and agents, so installing one for everyone is a way to give all members your team's standard setup as a single unit.